Fearing that his agent would forget everything, the developer of a piano-tuning scheduler starts copying its notes on each customer's instrument into a home-made file cache. He had read that memory is restricted in locked-down sandboxes.

The cache isn't needed. His agent runs on Claude Managed Agents (beta) in a cloud sandbox with `limited` networking, and its notes are in a memory store mounted in that sandbox. Mounted memory stores keep working, because the memory store restrictions apply only to Claude API calls.

What he does need to look for is sandbox code that changes memory stores by calling the Claude API at `api.anthropic.com`. Deleting a memory store that way, for example, fails with a key from the session's organization and with a key from another organization. Calls like that should move out of the sandbox before December 14, 2026.